Parts of a project sometimes refuse to click for the person working on them, and seeing the material laid out visually is one way to work through those sticking points. A person in that position can create visualizations with Claude, Anthropic's AI assistant, and use them to think through the pieces that remain unclear.